**A kickoff conversation before a hill-climb begins**

Two engineers discuss the plan that `/claude-api hillclimb` produced for their Claude-powered onboarding assistant. The workflow repeatedly edits the app and reruns a fixed eval to move a score.

**Mira:** I only asked it to raise the pass rate. Why is there a plan waiting for my answer?

**Tom:** No file gets edited until you give a clear yes, and the plan arrives without anyone requesting it. Check three things. The scope table has a "will change" column and a "won't touch" column, so you can see which files and knobs are in play. Then there is the question of who applies changes, and a short paragraph on how the rounds will run.

**Mira:** The paragraph says it starts by trying tool descriptions, the system prompt and `effort`.

**Tom:** Those are different levers. Trying several of them early shows where the headroom is, meaning where the score still has room to move.

**Mira:** And who applies changes?

**Tom:** Normally the loop does, and you look at the outcome afterward. The other option puts every round's diff in front of you for a yes or no before the eval runs.

**Mira:** The welcome text that new customers see is in the "will change" column.

**Tom:** Then take the second option. It is the recommended one for customer-facing copy, for legal, medical or regulated content, and for anything you have said a person must own. The choice is saved in `_state.json`, the loop's state file:

```json
"approve_each_round": true
```

**Mira:** And if only the tool descriptions were in scope, I could approve the plan once and let it run?

**Tom:** Yes. The sign-off exists so that you don't have to check in every twenty minutes.